At a logistics company, the developer tooling team wants problem reports about Claude Code to arrive in its own ticket queue. Engineers keep sending them from inside their sessions instead, despite reminders from the team lead, Arjun.

Setting `DISABLE_FEEDBACK_COMMAND` to `1` disables the `/feedback` command and Claude-drafted feedback. It also disables `/bug` and `/share`, which report through the same path. Before v2.1.212 those two were aliases of `/feedback`, so on those versions the command was disabled under every name as well.

```json
{
  "env": {
    "DISABLE_FEEDBACK_COMMAND": "1"
  }
}
```

Arjun places this in a `settings.json` file. An older configuration that uses `DISABLE_BUG_COMMAND` keeps working, because Claude Code also accepts that earlier name.